A support-operations developer is batching thousands of ticket summaries. Each one should draw on the company's MCP servers, carry some information about the request itself, and come back in a set output format.

Three optional fields in each request's `params` on the Claude API's beta Message Batches endpoint (`POST /v1/messages/batches`) cover these needs. `mcp_servers` is an array listing the MCP servers to use in that request, and it holds at most 20 entries. `metadata` is an object describing metadata about the request. `output_config` holds configuration options for the model's output, such as the output format.

For the format, she uses `output_config.format`. The older `output_format` parameter is deprecated and will be removed in a future release. If her company ran 25 servers, she would have to pick no more than 20 for any single request.